**What fast smoke tests tell me whether a Zoom Meeting SDK Windows build is basically healthy?**

The Zoom plugin's Meeting SDK Windows runbook calls these "Quick Probes" and lists three. First, init and auth succeed before any join or start attempt. Second, the join/start flow completes once on the target platform without stale state. Third, the core media controls, which are audio, video and share, respond to the expected events. The probes are step 6 of the five-minute preflight runbook in the partner-built Zoom plugin for Claude. They come just before the runbook's fast decision tree, which maps specific symptoms to likely causes.